**Token endpoint in a Tunnel OAuth configuration**

**Token endpoint** is the Tunnel OAuth configuration field to correct when browser sign-in succeeds but a Claude Enterprise MCP tunnel connector never connects. Usually, Claude can't reach the token endpoint. Add a route that sends the authorization server through the tunnel. Then, with an Owner, use the route's tunnel hostname in **Token endpoint** and in any **Registration endpoint**. During a sign-in, check the proxy's log to confirm that the token request arrives and the authorization server answers. Members must connect again after these steps.